Autosheet, a plugin that lets Claude run a spreadsheet agent in Google Sheets, offers row-by-row bulk processing with AI. According to its Claude marketplace listing, this processing runs at up to 1,000 rows per minute. The figure is stated as an upper limit. Tasks handled this way include classifying large datasets and deduplicating messy data.